**I've built roll-forwards by hand for years. What exactly does the Fund Admin plugin's version produce?**

The `roll-forward` skill in the Fund Admin plugin for Claude builds a roll-forward schedule for a balance-sheet account, that is, a schedule showing how the account moved from its opening figure to its closing figure. It follows this relationship: beginning balance plus activity less reversals equals ending balance. Each component of that schedule is tied to the general ledger (GL), so the tie-out covers the beginning balance, the activity and the reversals as well as the ending balance. The plugin's listing names month-end close packages as a use for the skill.